# Dynamic Workflows in Claude Code: What They Are and How a Run Proceeds

Anthropic introduced dynamic workflows in Claude Code on May 28, 2026, with the aim of helping Claude take on the most challenging tasks end-to-end. An update added to the announcement stated that the feature had become generally available.

In a dynamic workflow, Claude writes orchestration scripts dynamically, and those scripts run tens to hundreds of parallel subagents within a single session. A subagent is one of the agents that the work is distributed across. Claude checks its work before anything reaches the user. Anthropic claims that work a team would normally plan in quarters now finishes in days.

A run begins with the prompt. Claude plans from it, divides the job into subtasks, and fans the work out across subagents running in parallel. Results are checked before they are folded in, and the user returns to a single, coordinated answer. Some agents approach the problem from independent angles, other agents try to refute what the first group found, and the run keeps iterating until the answers converge. Anthropic describes this process as the way a workflow reaches results that a single pass can't.

The feature is built for parallel, long-running work that can extend into hours and days. Two properties support that length. Progress is saved as the run goes, so an interrupted job picks up where it left off and does not start over. Coordination also happens outside the conversation, and Anthropic says this keeps the plan on track no matter how big the task gets.